`anthropic.BetaManagedAgentsUserToolConfirmationEventParamsResultAllow` is assigned in only one place when Go code confirms a paused Claude Managed Agents tool call (Anthropic Go SDK, beta namespace): inside `if approve(current)`. Here `current` is the streamed event and `approve` is a function you write. Until that check passes, `result` holds the deny constant. Make `approve` return false when nobody is attending the run, so the call is denied.

```go
result := anthropic.BetaManagedAgentsUserToolConfirmationEventParamsResultDeny
if approve(current) {
    result = anthropic.BetaManagedAgentsUserToolConfirmationEventParamsResultAllow
}
confirmation := &anthropic.BetaManagedAgentsUserToolConfirmationEventParams{ToolUseID: current.ID, Result: result}
// send confirmation as OfUserToolConfirmation
```